**I'm following the self-hosted sandbox instructions for forwarding the work item's secret, and they set `ANTHROPIC_WORK_SECRET`. What do I change for production on our own Claude Managed Agents server?**

Swap the variable for a file. The work item's secret is the credential that your self-hosted server accepts for a single session. One workable order: pipe it to the container's standard input, have the container write it to a file that only its user can read, then point `ANTHROPIC_WORK_SECRET_FILE` at that file and start the worker. A container start script could look like this, with a path of your choosing and your worker's arguments in place of `...`:

```bash
umask 077
cat > "$HOME/work-secret"
export ANTHROPIC_WORK_SECRET_FILE="$HOME/work-secret"
exec cma-with-egress cma-with-repositories ant beta:worker run ...
```

The file must be written before the worker starts.